Choosing how to speed up a Claude API application depends on two findings: which wait users actually feel, and which part of the task consumes the time. Both come from the API-calling code and from timing logs, if the project keeps them. With those findings in hand, the candidates narrow to two or three suitable changes, and each one carries a note on its risk and on the work needed to measure it. This first stage of `/claude-api latency-optimize` is called the profile.